# Code review: a Python summarizer for Claude compliance activities

The function under review labels records from the `data` array of the Claude Compliance API feed (GET `/v1/compliance/activities`), parsed as Python dictionaries.

```python
def label(a):
    t = a.get("type")
    if t == "claude_chat_sync_source_updated":
        return "sync settings edited"
    if t == "claude_chat_updated":
        return "tool" if a.get("acted_through") else "person"
    if t == "claude_code_approvals_org_policy_updated":
        if a.get("github_repository_id") is None:
            return "policy has no location"
        if a.get("ghe_configuration_id") is None:
            return "policy repository on github.com"
        return "policy repository on GHES"
```

**Sync updates.** Every update gets the label "edited". The optional, nullable `config_changed` says whether the stored configuration of the chat sync source changed, sync settings such as path filters included. It is false for a re-sync or a metadata-only refresh of the same resource. Branch on true, false and missing separately.

**Chat updates.** The "person" label is unsupported. `acted_through` is omitted when the chat was not renamed through Claude's built-in renaming tool, yet a missing value does not show that a person made the update. The truthiness test also labels `unspecified` as "tool". Compare with `"claude_tool"` exactly, and tolerate new strings, because values may be added over time.

**Policy location.** On a Claude Approvals policy update, `github_repository_id` is the numeric GitHub ID of the repository holding the policy after the update. Null means the policy is in the GitHub organization's own `claude-config`, so "no location" is wrong.

**Host check.** The code reads the wrong field. `ghe_configuration_id` identifies the GitHub Enterprise Server configuration that the GitHub organization is on, with null for github.com. The repository's configuration is in `repository_ghe_configuration_id`, which is null for github.com and wherever `github_repository_id` is null.